# Decision guide: two ways to replace a CA on a Helm MCP tunnel

When you brought your own certificate material to a Claude Enterprise MCP tunnel, the procedure for replacing its certificate authority (CA) depends on what you supplied at deployment.

| You supplied | Helm value | Procedure |
| --- | --- | --- |
| A CA and its key | `caSecret` | Replace your own CA |
| A server certificate | `serverCertSecret` | Replace the CA of your server certificate |

Both procedures begin only after you finish preparing for the replacement.

**If you supplied a server certificate,** you renew it from the new CA on every install. Then you take the old certificate out of service by restarting the deployment in each cluster and watching the gateway pods:

```bash
kubectl -n mcp-tunnel rollout restart deployment/mcp-tunnel
kubectl -n mcp-tunnel get pods -l app.kubernetes.io/component=gateway
```

Proceed when the rollout has ended and the second command lists no old pod. Testing and revoking the old CA are the remaining steps.

**If you supplied a CA and its key,** the new CA goes into a newly named Secret, and you record the old Secret's name before pointing `certificates.caSecret` at the new one. Near the end, you test the tunnel with a tool call. Once it passes, and no sooner, you ask an Owner to revoke the CA with the old fingerprint under **Certificates**.

This path has one more step after revocation. Go through each cluster and delete the Secret with the recorded name, along with any new Secret that a repeated step left unused. Leave the `mcp-tunnel` Secret in place, and also the one currently named by `certificates.caSecret`.